**A brand-new chat has no previous response. Do I leave `diagnostics` off the first request?**

*First time trying cache diagnostics with the Python SDK.*

Keep it on and pass an empty ID. Cache diagnostics, which reports where a Claude API request diverged from the one before it, stores a fingerprint only for requests that include the `diagnostics` object. Sending `previous_message_id` as `None` (`null` in JSON) opts in:

```python
r1 = client.beta.messages.create(
    model="claude-opus-5-6",
    max_tokens=1024,
    cache_control={"type": "ephemeral"},
    system="You are an AI assistant analyzing a large document. <document>...</document>",
    messages=[{"role": "user", "content": "Summarize section 1."}],
    diagnostics={"previous_message_id": None},
)
```

Here `r1.diagnostics` is `None`, since nothing earlier exists to compare with. The second turn sends `r1.id`, the third sends the second response's `id`, and so on, always using the most recent response.